**SignWell in the Claude marketplace**

SignWell is a plugin listed in the Claude marketplace on claude.com. According to its listing, it is a Model Context Protocol (MCP) server that orchestrates SignWell's e-signature workflows. The listing sums up that work with four verbs and two objects: create, send, track, and manage documents and templates.

The server provides 14 tools, and the prefix of each tool's name shows which of three groups it belongs to. Six names begin with `document_`, six begin with `template_`, and two begin with `file_`.

The six document tools are:

- `document_create`
- `document_list`
- `document_get`
- `document_send_draft`
- `document_send_reminder`
- `document_completed_pdf`

Several of these names repeat the verbs in the plugin's description. "Create" appears in `document_create`, and "send" appears twice, in `document_send_draft` and `document_send_reminder`. Those two are the only tools among the 14 with "send" in their names. The last of the six, `document_completed_pdf`, is the only one whose name mentions a file format.

The smallest group holds the two file tools, `file_store` and `file_validate_text_tags`. They come last in the SignWell tool list, after the document tools and the template tools. Of the 14 tools, `file_validate_text_tags` is the only one with "validate" in its name.